**Q: I just started using Claude Duet and it hit a login screen on a website. How do I give it my password?**

Claude Duet, Anthropic's agent that works across your accounts on your behalf, offers two routes when a site asks for a password. You can type it into a sign-in form inside the Claude app, or you can let 1Password handle the login.

The 1Password route has three steps. Claude Duet asks for a credential, you approve that request in 1Password, and the credential goes to the browser without passing through the model. The in-app form is likewise designed so that the model doesn't see the password you type.